**Checking a design before making it: inspection and testing in Claude 3D Builds**

In Claude 3D Builds, an artifact type in beta on Pro, Max, and Ultra plans, Claude turns a description of a physical object into a 3D model that can be changed, tested, and exported for 3D printing. Between the first model and the finished object sit two kinds of checks: looking at the geometry and estimating behavior.

The inspection tools are in the artifact. "Measure" checks a distance. "Section" and "Explode" reveal the inside of the design.

Behavior is estimated in two ways. *Try it* is a view that places the design in a scene with simulated physics, where a person can interact with it. New designs include this view. A *stress test* estimates whether a part might bend or break under a load, and it is added by asking for one in the chat.

Both produce estimates, and passing either one does not rule out failure. Stress tests have specific blind spots. They examine one part at a time, and they do not account for joints, tipping, or sudden impacts. They also may not fully account for infill, which is how solid the inside of a print is. A test on a single shelf board, for example, leaves the joints and the chance of the unit tipping unexamined. A qualified person should review anything that could hurt someone if it fails.

When a check shows that a recent change made things worse, an earlier state can be recovered. Click the version number at the top of the artifact (such as v3), choose a version, and click "Restore this version."